The LTM P/E comparison chart in S&P Global's earnings-preview-beta report template is a horizontal bar chart of price-to-earnings ratios, sorted in descending order. The subject company of the report is highlighted in navy (#1a1a4e), and its competitors appear in light blue (#85c1e9). The chart is meant to show at a glance whether the company trades at a premium or a discount to its peers. The `createPEChart` helper handles the ordering:

```js
companies.sort((a, b) => b.pe - a.pe);
```